**Q: My understanding is that Campfire compared several AI models before going with Claude, and that benchmarks weren't the only factor. Is that correct?**

A: Yes. Anthropic's case study says Campfire, an accounting software provider for high-growth tech companies, evaluated multiple AI models and selected Claude for three reasons. The first was performance: Claude showed superior results in Campfire's own internal benchmarks, though the case study does not name the Claude model version. The second was Anthropic's technical support and implementation blueprints, which accelerated Campfire's product development. The third was Anthropic's established trust in the industry, described as essential for Campfire's security-conscious accounting and finance customers.